**Q: I'm fairly new to CMake. I installed the dev packages for my Linux GTK app on the Zoom Video SDK, but how does the build actually locate GTKmm, SDL2 and ALSA?**

It locates them through pkg-config. The Zoom plugin's "SDK Wrappers and GUI Integration" guide, in Anthropic's knowledge-work-plugins repository, has the `CMakeLists.txt` load pkg-config support first and then check for each library in turn:

```cmake
find_package(PkgConfig REQUIRED)
pkg_check_modules(GTKMM REQUIRED gtkmm-3.0)
pkg_check_modules(SDL2 REQUIRED sdl2)
pkg_check_modules(ALSA REQUIRED alsa)
```

Each `pkg_check_modules` call pairs a prefix with a module name: `GTKMM` with `gtkmm-3.0`, `SDL2` with `sdl2`, and `ALSA` with `alsa`. All four lines are marked `REQUIRED`. The prefixes reappear when the guide links the executable, as `${GTKMM_LIBRARIES}`, `${SDL2_LIBRARIES}` and `${ALSA_LIBRARIES}`.